The Primary Owner of a consulting firm's Claude organization notices that staff are adding plugin collections from assorted public Git repositories. She wants people to add only the firm's own collection, and to shut out one particular source.

An Owner or Primary Owner can limit which plugin marketplaces people add through Claude Code managed settings, and the lists also apply in Claude and Claude Cowork. In Organization settings, she finds Managed settings, clicks "Manage," and adds `strictKnownMarketplaces` (an allow list), `blockedMarketplaces` (a block list) or both to the JSON. She then clicks "Add settings" or "Update settings."

Allow list matching is case-sensitive, so she types the firm's GitHub organization name exactly as GitHub shows it. A source that appears on both lists is blocked.